**What an RTMS bot does when the signaling socket opens**

The moment the signaling WebSocket emits `open`, the bot in the Zoom plugin's Real-Time Media Streams (RTMS) example (anthropics/knowledge-work-plugins) speaks first, without waiting for any incoming message. Inside its `ws.on('open', ...)` handler it takes a timestamp, computes a signature, and serializes both together with a type label using `JSON.stringify`. The resulting object, `{ type: 'handshake', timestamp, signature }`, goes out through `ws.send` and is the signaling handshake message.